**Troubleshooting: HTTP 400 from `GET /v1/organizations/cost_report`**

**Symptom.** A request to the legacy Claude API cost report, which returns an organization's costs in daily buckets, fails with HTTP status 400.

**First check.** Read `error.details.error_code` in the response body. The endpoint has two error codes of its own, and both use status 400, so the status alone doesn't tell them apart. The general HTTP errors that any method can return are possible as well.

**`report_page_too_large`**

The requested page of the report has more usage than one page can hold. Send a lower `limit` and page through the rest. `limit` is the maximum number of time buckets in a response. It defaults to 7 and accepts values from 1 to 31, so a request that asked for 31 buckets has room to come down, as does one that relied on the default.

```bash
curl -G https://api.anthropic.com/v1/organizations/cost_report \
    -H 'anthropic-version: 2026-10-21' \
    -H "Authorization: Bearer $ANTHROPIC_API_KEY" \
    -d 'starting_at=2025-08-01T00:00:00Z' \
    -d 'group_by[]=description' \
    -d 'limit=3'
```

**`too_many_report_groups`**

A day in the report has usage in more groups than the report can return. Grouping is what the optional `group_by[]` parameter controls: it accepts any subset of `"description"` and `"workspace_id"`, and with one or more of them a single bucket's `results` list may contain multiple cost items. This error concerns one day's groups and not the number of buckets on a page, and its remedy differs from the one above. The error message names the endpoint to use instead, so log or display the full message and send the request to the endpoint that it names.